An IT architect at a consultancy has Claude available in Microsoft Foundry and wants the firm's Claude apps gateway to send developer requests there. He has the name of the Foundry resource and is unsure which URL to enter.

In most cases he enters none. He adds an upstream, meaning an inference destination in `gateway.yaml`, with the `foundry` provider:

```yaml
upstreams:
  - provider: foundry
    resource: example-foundry
    auth: { use_azure_ad: true }
```

The gateway derives the endpoint from `resource`, so `example-foundry` yields `https://example-foundry.services.ai.azure.com`. The `use_azure_ad: true` setting authenticates through `DefaultAzureCredential`.

The exception is a sovereign cloud. If a client's resource lives in Azure Government, for instance, he sets the optional `base_url` field to override the derived endpoint. He also adds a `models:` block, because Microsoft Foundry identifies models by admin-chosen deployment names.